A name, a greeting and an approach to selling are what Claude drafts for a new AI sales agent once a user points it at the business's website. The draft appears as one card, and the user's approval is what allows the agent to be created; the listing puts it as "Nothing is created until you say so." This setup flow belongs to the MyChatBot connector in the Claude marketplace.